**Fetching and caching `/.well-known/mcp-webhook-receiver.json`**

`/.well-known/mcp-webhook-receiver.json`, the document in which a receiver declares the path prefixes that accept webhooks, is retrieved by the server over the same SSRF-hardened path used for deliveries. Under the Model Context Protocol Events extension (SEP-3415, created 2026-10-05, Final), the server MAY cache it per origin for a bounded period, respecting HTTP caching headers. The resulting verification has a different scope from that cache: it is recorded per `(principal, url)`, like the other verification methods.